**Q: Do I need to upgrade to a paid Claude plan to get skills? I'm on Free and assumed they were locked.**

No upgrade is needed. Skills, the folders of instructions, scripts, and resources that Claude loads for specialized tasks, are available to users on the Free, Pro, Max, Ultra, Team, and Enterprise plans, so your Free plan is covered.

There is a separate requirement: the skills feature needs code execution to be enabled. If skills don't seem to be working for you in Claude, check whether code execution is turned on before concluding that your plan is the problem.